**Q: I've got a 3D printer at home but zero CAD skills. Is there something for Claude where I can just say what I need and get a file to print?**

Yes. 3D Print Designer is a plugin in the Claude marketplace that starts from a description of the part you need, such as a bracket, a box or a spacer. You explain the part in words, and you get back a file for your 3D printer in STL or 3MF format. Claude writes the design itself as OpenSCAD code, so your input is the description. The plugin's marketplace page has an "Add to Claude" button.